A git source for a Claude Code plugin marketplace makes Claude Code clone the whole repository that hosts the catalog. Since the plugin directories arrive with the clone, an entry `source` such as `./plugins/my-plugin` resolves. The marketplace has to be hosted in a git repository, and users have to add it with the repository URL. Adding it through a `marketplace.json` URL downloads only that file and leaves relative paths pointing at nothing fetched.